**What can I actually ask it? Pocket Capture connector, Claude.**

The Mojo — Pocket Capture connector lets you question your own lead-capture operation in plain language. You can ask who to follow up with among your captured leads, and how a particular capture point is converting. Broader questions work too: whether adoption is growing, and whether anything in your capture setup is broken or going to waste. A typical exchange after an event might start with "Who should I follow up with?" and move on to "How is the booth capture point converting?"